**I found a list of alerts and incident numbers in Anthropic's oncall-kit repo. Are those real outages from their CI?**

No, they are invented. The file `test-fixtures/corpus/alerts-channel.md` in the GitHub repository anthropics/oncall-kit is a test fixture, and its heading says so: "#ci-alerts scrollback (FICTIONAL — test fixture)". It imitates the message history of a #ci-alerts channel. A typical line records an alert firing and points to an incident thread, as in this one:

```
[2026-05-05] 🔔 `mq-depth` FIRING → thread: INC-2012
```

Some lines differ: `ci-disk-pressure-warning` entries read "auto-resolved 9m later, no action, no incident". The alert names, INC numbers and dates throughout the file are sample data and describe no real events.